**Design note: choosing the tools for a Claude reminder assistant**

*Context.* The reminder system in the Claude Academy course on Claude with Google Cloud's Vertex AI is written in Python and needs three capabilities. Each one is exposed to Claude as a tool, meaning a function that the application runs when Claude asks for it.

*Tools and the reason for each.*

| Tool | Reason it exists |
|---|---|
| `get_current_datetime` | Claude needs to know the current date and time. |
| `add_duration_to_datetime` | The course gives the reason that Claude isn't perfect with date-time addition. |
| `set_reminder` | The system needs some way to set a reminder. |

*Date arithmetic.* Six units are covered by `add_duration_to_datetime`: seconds, minutes, hours, days, weeks and months. Its return value is a formatted datetime string, for example "Monday, June 27, 2050 12:00:00 AM".

*Known limitation.* The course's `set_reminder` does not actually set a system reminder. It stands in for a real implementation and only prints confirmation details, namely the timestamp and the content. Anyone who needs a working reminder has to supply that behavior.

*Exposure to Claude.* The three schemas, which define the tools for Claude, are supplied in a single `tools` list on the `chat` call inside the `run_conversation` function. Claude is thereby told about every tool that it can use in the conversation.

```python
response = chat(messages, tools=[
    get_current_datetime_schema,
    add_duration_to_datetime_schema,
    set_reminder_schema
])
```